The `enroll_end_user` action type tells the Claude API to create a Verification Portal enrollment link for a user profile. Set it as `action.type` in the body of `POST /v1/user_profiles/{id}/action_urls`, and put the user profile's ID in the path.

```json
{"action": {"type": "enroll_end_user"}}
```

Create the user profile first, because a link can only be made for a profile that exists. Claude Platform on AWS uses a different endpoint for these links, and this one isn't available on Microsoft Foundry.